**Q: I measured my Claude app's eval baseline last week. Same code must give the same score, so I can compare today's prompt tweak straight against that number, right?**

That assumption is unsafe. Identical code commonly drifts by a few points between measurement days. When time or an environment change separates the baseline from a hill-climbing round, score a no-change control alongside the candidate: run the version without your tweak now, next to the version with it. Then gate the decision to keep the change against the control's score, and set the stale baseline number aside for that decision. Otherwise ordinary day-to-day drift can look like a gain or a regression caused by your edit.